A university research group's gateway lists `vertex_ai/claude-sonnet-4-6`, `bedrock/anthropic.claude-sonnet-4-5` and an entry called `lab-default`. One student sees the first two in Claude Code's `/model` picker but not the third. Another student, on an old install, sees none of the three.

Both results come from the ID filter in gateway model discovery, the opt-in startup lookup of `/v1/models` on Anthropic Messages gateways. Claude Code keeps an entry if `claude` or `anthropic` appears at any position in its `id`, regardless of case, and ignores everything else. The provider-prefixed IDs qualify, while `lab-default` contains neither word.

Before v2.1.223 the rule was stricter: the `id` had to start with `claude` or `anthropic`, which hid provider-prefixed IDs. The second student should update to v2.1.223 or later. `lab-default` can be added manually with the model configuration variables.